A research software engineer, Ingrid, has a long setup in which later settings depend on early decisions, so asking everything up front makes no sense. For Claude Code slash commands, the interactive-commands reference in the plugin-dev command-development skill (anthropics/claude-plugins-official) offers the Build Configuration Incrementally pattern. Its example frontmatter is `allowed-tools: AskUserQuestion, Write, Read`, where AskUserQuestion is the tool that gathers the user's choices. The command runs in four phases:

1. **Core Settings**: ask for them and save them to `.claude/config-partial.yml`.
2. **Review Core Settings**: show them to the user and explain what else needs configuring, in the form "[Setting A] (because you chose [X])", followed by "Ready to continue?"
3. **Detailed Settings**: ask questions based on the Phase 1 answers and merge the results with the core settings.
4. **Final Review**: present the complete configuration and ask for confirmation.

Ingrid's detailed questions thus follow from what her users chose first.